**Telling a rule violation from a thread failure**

Triage of a failed workflow run in Claude Managed Agents (beta) can use two kinds of evidence. A `workflow_run.error` sent after the start may report that the workflow, the program the agent wrote, broke a rule that isn't a limit. The events of failed threads may instead show a rate-limit or overload failure whose retries ran out, a cause that the run's ending leaves unnamed. Either path can close the run with the same value, `program_error`.